Anneke is a backend developer who trusts a tool's verdict more than her own eyes. She made a release-notes helper through **Create with Claude** in claude.ai, asked Claude in that conversation for it as a folder, and unzipped the download. She has read `plugin.json`, the plugin's manifest, twice and still wants a check on her own machine before sending it to Anthropic's directory.

Because she has Claude Code installed, she can run this command on the unzipped folder:

```bash
claude plugin validate
```

It checks the plugin, which is a package of skills, commands, and connectors. The check is worth running since Claude may include fields that the manifest doesn't use and leaves placeholders such as her name. The command needs Claude Code. Either way she compares `plugin.json` with the manifest guidance, then pushes the folder to a public GitHub repository and submits it.